A solo advisor has a review coming up with a couple who hold forty-odd funds and stocks, and nothing for that household is saved on her risk platform. She wonders how those holdings get matched to securities the platform recognizes.

The `/pre-meeting` skill in Anthropic's Claude for Financial Advisors plugin handles this when it builds a new saved portfolio on the portfolio analytics platform (for example BlackRock Advisor Center). It tells Claude to re-key today's holdings, which means running every position through the platform's security search before anything is built. The whole set goes in **one batched call**, not one call per ticker. Her forty positions are therefore resolved in a single request. The step applies only on the new-portfolio branch, when Claude is building a portfolio rather than analyzing one that is already saved.